**Setting a retired model ID in a request**

Retired model IDs are rejected in both places where a Claude Managed Agents (beta) request can set a model. Putting one on an agent returns a 400 error, and so does putting one in a session override, which is the model that code supplies when it creates a session. An override naming a supported model is accepted and replaces the agent's retired model. That replacement applies to the one session only; the agent itself still needs an update to a supported model.